**Q: We turned on prompt caching across three different Claude models. What should I consult to see what cached tokens cost on each?**

Open the Pricing page at https://platform.claude.com/docs/en/about-claude/pricing. It carries the full price list for Claude models, and prompt caching rates are part of it. Look up each of your three models individually, because the price of a cache read differs by model and no single figure holds for all of them. As one data point, Claude Opus 5.5 charges $0.20 per million tokens for a cache read, $5 for a 5-minute cache write and $8 for a 1-hour cache write. Don't carry those Claude Opus 5.5 figures over to another model without checking that model's own entry.